**Q: If I disable the built-in plugins in Claude Code, I lose my custom spinner tips and verbs as well, right?**

No, those keep showing. Claude Code 2.1.333 made a specific set of features depend on their built-in plugins running: `/stickers`, `/radio`, the spinner tips and words that ship with Claude Code, example prompts, and the mark in the tab title. When the matching built-in plugin isn't running, those features are unavailable.

Tips from `spinnerTipsOverride` and the words from `spinnerVerbs` are the exception, and they still show without those plugins. The dividing line for spinner text is between what Claude Code ships, which needs its plugin, and what those two names supply, which does not.